**Claude for Outlook shows "Can't check this email's label" and "This Outlook client doesn't support Microsoft Graph sign-in". I keep hitting Try again. Where's the skip option?**

That screen has none. It appears because your organization requires a check of the email's sensitivity label, and the Outlook client you are using cannot run that check. "Continue without mailbox access" is not offered there, and Try again will not help however often you select it.

You have two ways to use Claude on that email: update Outlook, or open it in Outlook on the web. The same Microsoft Graph sign-in message can appear on the ordinary setup screen, where continuing without mailbox access is possible, but only when the organization does not require the label check.